**Target scenarios of the Form Completion Assistant guide**

The Zoom plugin's Form Completion Assistant guide, in Anthropic's knowledge-work-plugins repository, lists target scenarios for co-browsing help in three sectors, with four kinds of form in each:

- **Financial services:** loan applications, account opening forms, investment questionnaires and insurance claims.
- **Healthcare:** patient intake forms, insurance enrollment, medical history questionnaires and telehealth registration.
- **E-commerce:** complex checkout flows, B2B order forms, subscription sign-ups and custom product configurators.